**I assumed `cleanupPeriodDays` would clear old transcripts out of my S3 session store too. Why is the bucket still growing?**

That CLI setting sweeps only the local-disk transcripts under `CLAUDE_CONFIG_DIR`, and it works independently of S3. The S3 reference session store for the Claude Agent SDK for Python never deletes objects on its own.

The adapter does implement `delete()`, which removes all part files for a session, but it runs only when you invoke `delete_session_via_store()` from the SDK. For automatic expiry, configure an S3 lifecycle policy on the bucket or prefix that holds the transcripts. Without such a policy or explicit deletion, the objects stay where they are.